Rumors in a developer chat room are how the maintainer of a real-estate listing describer learns that a Claude model may be on its way out. She then guesses at a substitute by comparing model names.

There is an authoritative place for both answers. Anthropic publishes all API deprecations, each alongside recommended replacements, at https://platform.claude.com/docs/en/about-claude/model-deprecations. The list exists because Anthropic regularly retires older models when safer and more capable ones launch. Her describer runs on Claude Models on Google Cloud (Anthropic managed), the Claude API that Anthropic runs and that she reaches through a Google Cloud project. She can open the deprecations page, look for the model her code names, and read which replacement Anthropic recommends before changing anything. For remaining questions about a model, Anthropic Support at https://support.claude.com/en/articles/9015913-how-to-get-support is the contact.